A tabletop-campaign helper records characters and plot threads in memory stores between sessions. Its developer plans to stop containers from the host during deployments and wants the latest edits saved first.

For Claude Managed Agents self-hosted sandboxes (beta, header `managed-agents-2026-04-01`), a Python SDK entrypoint handles this by running the worker as an asyncio task and canceling it on a stop signal:

```python
import asyncio
import contextlib
import signal
from anthropic import AsyncAnthropic
from anthropic.lib.environments import EnvironmentWorker


async def main() -> None:
    async with AsyncAnthropic() as client:
        worker = EnvironmentWorker(client, workdir="/workspace")
        task = asyncio.create_task(worker.handle_item())
        loop = asyncio.get_running_loop()
        for signum in (signal.SIGINT, signal.SIGTERM):
            loop.add_signal_handler(signum, task.cancel)
        with contextlib.suppress(asyncio.CancelledError):
            await task


asyncio.run(main())
```

`loop.add_signal_handler` ties `SIGINT` and `SIGTERM` to `task.cancel`. When the container is stopped, the cancellation lets the worker upload the memory files that changed and remove the memory store directories before exiting. The `contextlib.suppress` block absorbs the `asyncio.CancelledError` from the awaited task.